A successfully created session does not prove that a private repository was mounted. Claude Managed Agents (beta) creates the session even when no GitHub token was given, and the clone of the private repository fails only after that point. Private code needs a GitHub token with the `repo` scope. Pass it in the `authorization_token` field of the `github_repository` resource, a field that is optional in general but needed in this case.